A procurement lead at a mid-sized retailer is shortlisting agencies and keeps seeing the name Brainlabs in articles about AI at work. Before reading further, she wants to know what kind of company it is and who works there.

Brainlabs is a media agency. It has offices across the US, UK, LATAM and APAC, and it runs media and advertising campaigns for mid-sized and enterprise clients across industries. Its workforce is roughly 1,000 people, made up of strategists, media planners, data scientists and creative leads. Anthropic's customer case study on Brainlabs lists it under professional services as a large company located in North America. The size matters to the story the case study tells: an agency this large runs dozens of recurring workflows, so work rebuilt by hand in every team adds up quickly, which is why Brainlabs rolled out Claude Cowork to its full workforce.